**My filter `rating == "control_failed"` on Security posture results from the Compliance API matches zero rows, even though we attested two controls as Failed. What's wrong?**

You are comparing a result against an attestation value. Security posture in claude.ai keeps two separate vocabularies:

- Attestation values, which a person records: `completed`, `accepted_risk`, `control_failed`
- Control results, which the endpoint returns in `rating`: `passed`, `failed`, `not_attested`, `descriptive`

An attestation of Failed is written `control_failed`, and the result that it produces is `failed`, so filter on `rating == "failed"`. That filter also catches controls that miss their recommended value without any attestation. Controls that are not rated are the exception: an information-only control stays `descriptive` even when someone attests it as Failed.